"It fixes the same number of issues, so why bother switching?" That was the verdict of a two-person team whose parking-payment app relies on Claude Opus 4.7 for automated code fixes, after a short trial of Claude Opus 4.8. Their trial counted successes and ignored spend.

An upgrade can pay in cost alone. On Anthropic's 478-problem SWE-bench Pro subset, priced as a customer is billed, Claude Opus 4.8 solved the same share of tasks as Claude Opus 4.7 for 14% less per solved task. Both models ran at their shipped defaults, with one run per model, between August 17 and 19, 2026.

The team should repeat its trial and record the total cost for each model, then divide by the number of issues fixed. Since Anthropic's result comes from single runs on a benchmark subset, their own repository is the test that decides the switch.